To keep Claude's NDA reviews tied to a team's own positions, tell it five things once. Say which side the team signs as, such as the receiving party. Limit the review to the positions in a named playbook file. Require a full read, including schedules, before any report. Have Claude name any referenced document it cannot open. Forbid legal conclusions that the playbook does not support. These directions go in the instructions of the Claude project holding the playbook, where every chat begun in that project uses them.